Imagine one service calling Claude Opus 5.6 at fast speed and another calling Claude Opus 5.5 at fast speed, on a platform that offers the faster option for both models. Heavy use by the first service reduces what is left for the second. The reason is that, wherever both models have fast mode, they count against a single shared fast mode rate limit.